**Reminder delivery and limit**

Reminders in Claude Desktop on third-party (3P) 20.12914.0 or later are sent into a task at a set time so that Claude goes on working there. A reminder that comes due while the app is closed isn't lost: it's sent the next time that the app opens. There is also a cap. After 100 reminders in a row with no message from the user, Claude can't set another one in that task.